Four is the default request concurrency when Promptfoo runs the classification evaluation from Anthropic's claude-cookbooks repository with `npx promptfoo@latest eval`. Anyone who would like more requests to run concurrently can pass a higher number on the command line. The cookbook's example uses 25, and the option that carries the number is the `-j` flag:

```
npx promptfoo@latest eval -j 25
```